**`"disabled"` compared with `"log_only"`**

`"disabled"` and `"log_only"` are the two delete-propagation values of `EnvironmentWorker` under which no delete reaches a memory store in self-hosted Claude Managed Agents (beta). `"disabled"` never deletes from the store. `"log_only"` performs the same checks as the default `"enabled"` and then logs each delete it would have made, which suits an audit before `"enabled"` is trusted. The option is `memory_sync_deletions` in Python, `memorySyncDeletions` in TypeScript and `MemorySyncDeletions` in Go.

```python
EnvironmentWorker(client, environment_id=environment_id, environment_key=environment_key,
                  workdir="/workspace", memory_sync_deletions="log_only")
```